**Setting the version and beta headers for a vault credential lookup**

To match Anthropic's example calls for reading a credential out of a vault, a Claude API request sends two headers together, one stating the API version and one naming the beta. For Retrieve a Credential (`GET /v1/vaults/{vault_id}/credentials/{credential_id}`), the version header is `anthropic-version: 2026-10-21`, and the beta header that accompanies it is `anthropic-beta: managed-agents-2026-04-01`.